**Q: The M365 Admin Center threw an error on my Claude Office add-in manifest. I thought it just stored the file without checking it?**

That belief is mistaken: the Microsoft 365 Admin Center validates the manifest when you upload it. The claude-for-msft-365-install setup wizard expects that kind of error to have been caught earlier, in Step 4, where the manifest is generated and then checked with the `office-addin-manifest` validator. Its advice for an upload error is to re-run `npx office-addin-manifest validate`. In Step 4 the wizard runs it like this:

```bash
npx -y office-addin-manifest validate manifest.xml
```

If you also generated the separate Outlook manifest, the same command applies to `manifest-outlook.xml`.